After pointing a contract-clause extractor at another Claude model, a legal-tech developer sees response times and token counts shift, though the prompt is untouched. The requests never said how hard the model should work; they relied on whatever it does out of the box. One thing to check is effort, the Claude API setting that determines how many tokens a model spends on thinking, text and tool calls. Default effort levels differ between Claude models, so a request that leaves effort unstated can run at one level on the old model and at a different level on the new one. The fix is to set effort explicitly in every request, choosing a level that the model accepts with the `thinking` setting the code sends. Comparisons between models then have a known level on each side.